**We'd like to see when an admin switches on the option that lets Smart Reports show findings for named people. Is that logged anywhere?**

Yes, the Compliance API feed (`GET /v1/compliance/activities`) logs it as `claude_insights_attribution_setting_updated`. The activity records that an organization admin set the organization-wide setting that permits Smart Reports to be opened in the attributed rendering, which is the view that ties findings to individual, identified members. While the setting is off, no member can open that rendering. The event includes an `actor` field, plus the optional booleans `previous_value` and `current_value` for the state before and after the write.